A spreadsheet from Claude can look plainer in the conversation than it really is: color-coded cells, typography, formatting and working formulas may be missing from view even though the file contains them. Downloading and opening the Excel file reveals the complete sheet, and that step should come ahead of any request for edits. The plain view is the chat preview, which displays basic table structure.